**Decision guide: does the SageMaker AI plugin match your work?**

A developer browsing the Claude plugin marketplace on claude.com will find a plugin named SageMaker AI. Three questions help compare a project with what its listing claims.

*Which platform does the project use?* According to the listing, the plugin covers "the surface area of Amazon SageMaker AI," and the knowledge it offers is "deep AWS AI/ML expertise," meaning expertise in artificial intelligence and machine learning on Amazon Web Services. A project that uses Amazon SageMaker AI falls inside that stated scope.

*What stage is the model at?* The listing says the plugin helps users build, train, and deploy AI models. A team creating a model, a team training one and a team deploying one are each doing work that the description names.

*Where does the work happen?* The listing's claim is that the AWS expertise arrives directly in the user's coding assistants. That fits someone who already does model development with a coding assistant and wants SageMaker knowledge available there.

As an example, consider an engineer who has built a model with a coding assistant and next has to train it and deploy it with Amazon SageMaker AI. The platform, the tasks and the working environment all match the listing's description of the SageMaker AI plugin.